# Worked example: reading one Claude Design project's history from compliance activities

A team lead wants to reconstruct what happened to a Claude Design project. She collects the activities from the Compliance API feed (`GET /v1/compliance/activities`) that share its `design_project_id`. Four of them are shown here with placeholder IDs and with `actor`, `id`, `created_at`, and the organization fields trimmed.

```json
[
  {"type": "design_project_created",
   "design_project_id": "design_proj_B",
   "creation_method": "remix",
   "project_type": "project",
   "source_project_id": "design_proj_A"},
  {"type": "design_project_member_role_updated",
   "design_project_id": "design_proj_B",
   "principal_id": "user_C", "principal_type": "account",
   "previous_role": "viewer", "role": "editor"},
  {"type": "design_project_member_removed",
   "design_project_id": "design_proj_B",
   "principal_id": "user_C", "principal_type": "account"},
  {"type": "design_project_deleted",
   "design_project_id": "design_proj_B"}
]
```

The first record shows the project's origin. Its `creation_method` is "remix"; the other possible values are "direct", "duplicate", and "template_from_project". The optional `project_type` is "project" here and could also be "template" or "design_system". Because a remix derives from something, `source_project_id` names project A. A duplicate or a template made from a project fills the field in the same way, whereas direct creation leaves it unset.

In the second record, a member's role changed. `role` is the result of the change and is one of "viewer", "commenter", or "editor", while the optional `previous_role` is the starting point. This user went from viewer to editor.

The third record, `design_project_member_removed` (`DesignProjectMemberRemoved`), reports that the member's access was revoked. It names the project, `principal_id`, and `principal_type`, and it has no role field, so the lead takes the user's last known role from the record before it.

Finally, `design_project_deleted` reports that the project identified by `design_project_id` was deleted.